A learning contract with the user is formed when a notebook announces its objectives at the beginning and returns to them at the end. To create one, an author of a Claude Cookbooks notebook lists Terminal Learning Objectives (TLOs) and Enabling Learning Objectives (ELOs) upfront, and the conclusion then maps back to them. Both the practice and the phrase "learning contract" appear in the style guide of the cookbook-audit skill in the anthropics/claude-cookbooks repository.